**Q: Can I force a Claude Managed Agents agent's model requests to be served from the US? What values are there?**

Yes, with `inference_geo`, the setting for where model requests run. When compliance requires a specific geography, pin it on the agent rather than relying on the workspace default. The `model` argument becomes an object holding the model `id` and the geography. With the Anthropic Python SDK:

```python
MODEL = "claude-sonnet-5-5"
agent = client.beta.agents.create(
    name="residency-pinned agent",
    model={"id": MODEL, "inference_geo": "us"},
    # other agent settings
)
```

The accepted values are `"global"` and `"us"`. Your choice is bounded by the workspace's `allowed_inference_geos`, so the geography you pin has to be one that the workspace allows.